To see one person's Zoom meetings over a date range, an app puts that user's ID in the report path and bounds the period with `from` and `to`. The Zoom plugin's "Usage Reporting & Analytics" example also sets a page size of 300, and it takes its result from `response.data.meetings`. The parameters it sends are:

```javascript
params: { from: fromDate, to: toDate, page_size: 300 },
```

They go on a GET request to `https://api.zoom.us/v2/report/users/{userId}/meetings`, made by the guide's function `getUserActivity`.